Auto, the Claude Enterprise model router that Anthropic released in beta on December 14, 2026, is opt-in only. Admins can turn it on for the whole organization or for custom roles. Once it is enabled, Auto becomes the default in the model picker for those members, who can still switch to any other model available to them.